Code that receives a Zoom webhook gets a JSON object with three fields at its top level, per the webhooks reference in the partner-built Zoom plugin for Claude (repository anthropics/knowledge-work-plugins). The name of the event, such as `meeting.started`, is in `event`. A numeric value is in `event_ts`, and a nested object is in `payload`. The first two lines of the sample look like this:

```json
"event": "meeting.started",
"event_ts": 1234567890,
```